`events.stream(&session.id)` can be called again after a Claude Managed Agents (beta) session stream drops, and in the Rust SDK it is the first of three steps in a reconnect that loses no events. A reopened stream carries only later events, so the second step reads the history to fill the gap. The third step ignores any event whose ID the client has already handled.

```rust
let events = client.beta().sessions().events();
let mut stream = events.stream(&session.id).await?;  // 1. reopen
let history = events.list(&session.id).auto_pager(); // 2. read the history
// 3. skip event IDs that were handled earlier
```